Blank replies began appearing in a sewing-pattern assistant, but only now and then. The app, built on Claude Sonnet 4.6, takes its answer from `response.content[1]`, a shortcut that assumes reasoning always fills the first slot.

The shortcut dates from extended thinking, under which Claude Sonnet 4.6 thinks at the start of each assistant turn. The app recently moved to adaptive thinking (`thinking.type` set to `"adaptive"`), where the model thinks only when the request calls for it. Some Claude API responses therefore contain no thinking block, and any code that depends on one has to change. Select blocks by their type, as in this Anthropic Python SDK loop:

```python
for block in response.content:
    if block.type == "text":
        print(block.text)
```

The loop prints the answer whether or not a thinking block came with it.